**The history-editing check on the Claude API**

The Claude API's preserved thinking check, also called the history-editing check, tests whether a thinking block sent back in a request still belongs to the conversation that produced it. A failing request can get this 400:

```
messages.N.content.M: Invalid `signature` in `thinking` block. The block is bound to a different conversation. Remove the block, or set `thinking.block_binding.prefix_mismatch_behavior` to "drop_block".
```

The error means that the system prompt, the tool list or an earlier message changed after the block was produced. It applies to Claude Fable 5.2 and 5.1, Claude Mythos 5.2 and 5.1, Claude Opus 5.6 and 5.5, and Claude Sonnet 5.6 and 5.5, with enforcement varying by model.